Saving a security control attestation again with an unaltered status does not always produce the same label in the Claude Compliance API feed. The save may show up with action `renewed` or with action `changed`. Because `changed` also covers an administrator replacing the attestation with a different status, compare `status` with `previous_status`: equal values mean that the status stayed the same. These fields are on the `org_security_control_attestation_updated` activity from `GET /v1/compliance/activities`.